A short patch and a long patch compete on equal terms when a developer is improving a Claude-powered app against an eval. If cases fail because one fact is absent, adding that fact is the entire repair. The same can be true of a new tool or of a different value for `effort`. Fixing a failure at its root therefore does not require a big rewrite, since hill-climbing judges each change by its effect and ignores diff length.